For "all true" to mean "independently confirmed," the wrapper script should be the one that updates the contract file, doing so when the evaluator returns `PASS`. The anthropics/cwc-long-running-agents README offers this as an alternative to its example loop, where the two results are separate: the evaluator subagent gives a verdict of its own, while the builder marks features as passing in `test-results.json`, held by the verify-gate hook to reading evidence first.